Over a year, the prompts behind a travel-itinerary builder have drifted. One wraps hotel brochures in `<x>`, another in `<stuff>`, and a third lists them flat with nothing to group them. All three go to Claude Sonnet 5.6 over the Claude API.

Two practices apply when XML tags structure prompts for current Claude models, including Claude 4.6 and later models and Claude Haiku 4.5. First, tag names should be descriptive and consistent across prompts. Second, tags should nest when the content has a natural hierarchy. A set of brochures has one, so the group goes inside `<documents>` and each item inside `<document index="n">`:

```xml
<documents>
  <document index="1">{{HARBOR_HOTEL_BROCHURE}}</document>
  <document index="2">{{HILLTOP_INN_BROCHURE}}</document>
</documents>
```

The developer then adopts these same names in all three prompts.